**Q: Did Daniel MacArthur give any warning about rolling out agentic tools to research teams, and did he think the effort pays off?**

He gave a warning and a forecast. In a Q&A with Anthropic about Claude, Professor Daniel MacArthur of the Garvan Institute of Medical Research cautioned that empowering teams to use agentic tools "isn't easy." He said it may require substantial changes to things like IT governance.

Despite that, MacArthur said he expected to see "a massive difference over the next couple of years" in the output of research organizations. The prediction was conditional: it applied to organizations that successfully empower their teams to use agentic tools.